"What actually changed in WebAssembly runtimes this week?" The head of engineering at a browser-based CAD company puts that question to her team every few days, and whoever answers spends an afternoon reading blogs and writing up notes. She would like the reading and the write-up done by an agent that someone else has already designed.

Claude Managed Agents has a quickstart template built for this job, called Field monitor. Its description is "Scans software blogs for a topic and writes a weekly what-changed brief." The template is identified by the key `field-monitor`, which serves as its console key and also appears as the template name in the agent's metadata. For her team the topic would be WebAssembly runtimes, and the output is a weekly brief on what shifted, produced by an agent running `claude-opus-5-6`.